Priya sells office cleaning contracts and has time for only one more call today. Two prospects in her HubSpot account look equally promising, and she needs a reason to pick one.

Anthropic's small-business plugin settles such ties in its lead-triage skill by pulling several HubSpot contact fields. For authority, it reads `jobtitle` and `hs_buying_role`. For pipeline, it reads `num_associated_deals`, because a lead with pipeline attached outranks one without. It also reads `hs_is_unworked`, where `true` means nobody has touched the lead yet.

When the scores are flat, the skill's ladder ranks a `hs_buying_role` containing `DECISION_MAKER` first, then `CHAMPION`, then the rest. For `jobtitle` it looks for seniority words: VP, Director, Head, Chief, Owner and Manager.